# Content modes in OpenTelemetry tracing for the Claude API

The Claude API and the Anthropic SDK can both record their work as OpenTelemetry spans. A span is one step in a trace, such as a model request or a tool use, and a trace is the full record of one request through your system. How much each span reveals depends on a setting called the content mode, which decides whether model prompts and responses are written into spans.

The mode is not one global switch. Every destination (a place the API exports its spans to) has a content mode, chosen when you add that destination. Every SDK client also has one, chosen when you configure the SDK. Two destinations can therefore differ from each other, and an SDK client can differ from both.

Two modes exist:

| Mode | SDK value | What spans hold |
|---|---|---|
| Metadata only (default) | `metadata_only` | Identifiers, timing, status, token counts, and text that you choose |
| Full content | `content` | All of the above, plus prompts and responses |

"Text that you choose" covers the names and descriptions of your agents and tools and the names of your MCP servers. That text is exported even in the default mode, while the conversation itself is not.

Full content gives the most visibility. With prompts and responses in the spans, you can read whole conversations, work out why a run failed or was slow, and build evals from real traces. Once the content arrives, your observability platform keeps it under that platform's own access and retention settings. Check those settings against your organization's requirements.